Retyping long instructions by hand invites typos, and a developer at a pet-grooming franchise fears dropping a setting while moving a configured Slack channel into Terraform. Importing avoids the retyping. Anthropic's Terraform provider for Claude Tag (Claude in Slack, a beta API for Claude Enterprise organizations only) can adopt the channel and keep its stored settings.

The developer writes no resource block, only an `import` block with the channel's `slch_` ID, which is Claude Tag's ID and not Slack's:

```hcl
import {
  to = anthropic_beta_claude_tag_slack_channel.incidents
  id = "slch_011CZkZmRt4vNq8sHbYw2KdX"
}
```

Then comes the plan:

```bash
terraform plan -generate-config-out=channel.tf
```

Terraform writes a resource block containing the stored settings to `channel.tf`. The developer reviews those generated settings and runs `terraform apply`, after which the `import` block can be deleted. A workspace is imported the same way, using its `slws_` ID.